**Putting a proxy or LLM gateway in front of Claude Platform on AWS**

Organizations that send traffic through a proxy or LLM gateway can keep doing so with Claude Code on Claude Platform on AWS (Anthropic's API with AWS authentication and billing). The gateway qualifies as long as it passes along, without changes, the workspace and authentication headers that Claude Code attaches as usual. Alongside `CLAUDE_CODE_USE_ANTHROPIC_AWS=1` and the workspace ID, the proxy's address goes in `ANTHROPIC_AWS_BASE_URL`:

```bash
export CLAUDE_CODE_USE_ANTHROPIC_AWS=1
export ANTHROPIC_AWS_WORKSPACE_ID=wrkspc_01ABCDEFGHIJKLMN
export ANTHROPIC_AWS_BASE_URL=https://anthropic-proxy.example.com
```